Priya sells logistics software and ends most days with five or six calls behind her and nothing recorded. Her habit is to keep Google Calendar open on one monitor and Salesforce on the other, copying names across and typing up each call from memory.

Claude in Chrome, the browser extension available to all paid plan users, can take over that cross-referencing. It reads her Google Calendar, finds each meeting's attendees among her Salesforce contacts, and drafts an activity log for every call. Priya's part is the context: a few lines on what was discussed in each meeting. Claude handles the formatting, and she reviews every draft before Claude creates any records. She logs into both sites in Chrome and asks Claude to log today's calls.